Is the Compliance API enabled for your organization on Claude Platform on AWS? One request settles it. If the API is off, you receive status 400 with the message `Compliance API is not enabled for this organization`. If it is on, you receive a list, which may be empty because events can need up to 2 business days to show up. The request is the Activity Feed call, `GET /v1/compliance/activities`.